**Q: I'm new to protocol auditing and an early reachability audit from the Claude Security plugin flagged a "missing state guard." What does that mean?**

It means a message handler can be dispatched in protocol states where its message is not valid, and no code checks the state. A state guard is a check that consults the connection's state before letting a message be processed. In the early reachability audit, stage 2 of the attack-surface-analysis skill in the Claude Security plugin for Claude Code, this is one of three shapes of state-ordering gap. The others are parse before state check, and out-of-order or repeated transitions. Every such gap is a finding, and the skill tells Claude to name the smallest change that would fix it, such as adding the state guard.